**What `requires_action` asks of a raw HTTP client**

`requires_action` tells a client of Claude Managed Agents (beta header `anthropic-beta: managed-agents-2026-04-01`) that the agent has not finished and that the session is waiting on the client. Over raw HTTP there are two replies, both posted to `/v1/sessions/$SESSION_ID/events`. A `user.tool_confirmation` event answers a tool call that paused for approval. A `user.custom_tool_result` event delivers the output of a custom tool, which is a tool the client runs itself.

```json
{ "type": "user.tool_confirmation", "tool_use_id": "sevt_abc123", "result": "deny" }
```

```json
{ "type": "user.custom_tool_result", "custom_tool_use_id": "sevt_abc123", "content": [{ "type": "text", "text": "No linting errors found." }] }
```